**`fallback` blocks and `usage` in non-streaming middleware responses**

A `fallback` block marks a handover from a refusing model to the next one. For non-streaming requests, the Claude SDKs' beta refusal fallback middleware puts one such block per handover at the start of the returned message, and `usage` reflects the final request. Every refusal is retried, token or no token, and an exhausted list yields the last refusal unchanged. PHP differs: it adds the block only when the retry carried a credit token, and then it also populates `usage.iterations`.